**Troubleshooting: credential helper scripts in Claude Desktop on 3P**

These entries apply to Claude Desktop on 3P (third-party mode) when it obtains its inference credential from a helper script, the executable set in `inferenceCredentialHelper`.

**Browser sign-in takes longer than the app waits.** The wait is set by `inferenceCredentialHelperTimeoutSec`, shown in the app as "Credential helper timeout" and available since version 1.8089.0. Unset, it is 60 seconds. Raise it for a script that opens a browser for sign-in; the accepted range is 1 to 600.

**The script needs the user, yet it is rerun mid-session.** When a credential expires during a session, the app runs the helper again in order to recover silently. That behavior comes from `inferenceCredentialHelperSilentRefreshEnabled` (boolean, since 1.10628.0), which is true by default. Set it to false if the script cannot run without user input.

**The script prompts at the wrong moments.** Claude Desktop sets `CLAUDE_HELPER_CONTEXT` for the helper so that the script can decide whether to prompt the user. Base that decision on it, and keep prompt text off standard output, which may contain only the token or the token-and-headers JSON.

**Arguments contain stray quotation marks on Windows.** A `.cmd` or `.bat` helper is given each entry of `inferenceCredentialHelperArgs` inside double quotes. Read the argument with `%~1` to drop them:

```bat
set "TENANT=%~1"
```

**A changed value from a bootstrap server has no effect yet.** The timeout, silent-refresh and argument keys are consent required. The user must approve a bootstrap-delivered value first, unless machine-scoped device management set that server's address or `trustBootstrapDelivery` overrides the default.